An organization that cannot retrieve, set or delete spend limits with an Admin API credential has a dedicated error in the Claude API's beta Spend Limits API. Retrieval is covered along with setting and deleting, even though the error's name mentions only writes. The HTTP status is 403, the details arrive as a `BetaSpendLimitsAdminAPIWritesNotEnabledErrorDetails` object, and the error code is `spend_limits_admin_api_writes_not_enabled`.

```
HTTP status 403
error_code: "spend_limits_admin_api_writes_not_enabled"
```